**From a chat to work a team can execute**

Pulling in meeting notes, assigning owners and setting due dates can all be done without switching tools, according to one Claude marketplace listing. That same listing says a chat with Claude can become projects, tasks and timelines that a team is able to see and execute. These claims describe the Wrike plugin for Claude, which connects Claude to a Wrike workspace.